A character setup for Claude, the description of the persona in a role-based application, should be detailed. It should give information on the character's personality, its background, and any specific traits or quirks it has. This level of detail helps the model emulate the character's traits better and generalize them, which supports keeping Claude in character.